After running an analysis of soil samples with Claude Science in Claude, an agronomist has a results table sitting in the chat. His lab manager wants the numbers in a different file type, so he has started retyping them by hand.

The retyping is unnecessary. In Claude Science, the figures, tables and other files that Claude makes from an analysis and sends in the chat are called artifacts, and his results table is one of them. When someone needs a file in another format, the way to get it is to ask Claude for it. The agronomist writes a message in the same chat that names the table and the format his lab manager wants.